Non-promptable offerings on a cloud platform have an extra first step when they provide Enterprise Frontier Safeguards (EFS) to end customers, meaning your own customers. Ask your account team which EFS requirements apply to the offering, and do so before you create any user profiles. Claude Platform on AWS counts as a cloud platform for this purpose, so a non-promptable offering there needs the same conversation.